**Do I need a special response parser for PDF questions, or can my existing Claude Messages API handler cope?**

Your existing handler fits. The reply is a regular `message` object whose `role` is `assistant`. Claude's analysis of the PDF arrives as `text` blocks in the `content` array, and token consumption is reported in `usage` as `input_tokens` and `output_tokens`. A sample reply from `claude-opus-5-6`:

```json
{
  "id": "msg_01Hfp8YuFjQ55VgWbpdHDehB",
  "type": "message",
  "role": "assistant",
  "model": "claude-opus-5-6",
  "content": [
    {
      "type": "text",
      "text": "This document is an addendum to the Claude 3 model card, reporting updated evaluation results. The key findings include..."
    }
  ],
  "stop_reason": "end_turn",
  "usage": {
    "input_tokens": 45000,
    "output_tokens": 300
  }
}
```

Read the answer from the `text` field of each text block.